**`events/poll` is stateless (MCP Events, SEP-3415)**

`events/poll` requires no per-client state on the server under the MCP Events extension as accepted in SEP-3415 (Final, created 2026-10-05). Every request supplies the event name, arguments and cursor, so the server need not remember earlier polls. A server SDK MAY hold ephemeral derived state, such as a poll-lease table that drives lifecycle hooks or a ring buffer of recent events for emit-only event types. Neither is required to answer a poll, both can be rebuilt, and neither is owed to any particular client.